**How to Catch Up on a Claude Investigation in Slack**

Responders who join late can orient themselves from the markers that the claude-tag-oncall plugin has @Claude Tag maintain.

**Step 1: Look at the reaction on the alert.** Claude keeps exactly one there on every investigation, asked for or not.
- 👀 appears from the moment it starts looking.
- 🏁 `checkered_flag` replaces it when the investigation is done.
- 🔁 `repeat` marks a flapping close, or the verdict a person still has to act on is used.

Do not take 🏁 as an all-clear. The plugin uses a flag and not a checkmark so that it reads as the investigation finishing, not the incident being resolved. Relays of the alert that were deduped into the same thread get the same swap, and 👀 is removed each time.

**Step 2: Open the pin.** An incident has one live pin. Once an investigation starts, the pin is its status message, which supersedes the init-time pin. When the incident closes with a postmortem, the postmortem's pinned post takes over.

**Step 3: Reread the status message.** It is edited in place, silently, as steps complete. A quiet thread may only mean that there has been no major development, finding, question or blocker, since those and an at-most-hourly heartbeat are what new replies are for.

**Step 4: Read any post without preparation.** Interim updates, findings, handoffs and write-ups are all meant for a "zero-context reader" who has never seen the service or the incident. Expect short plain sentences on what it is, what users see, since when, and what is being done.